**`match` and `transform` also apply to `events/poll`**

`match` (which selects the subscriptions that receive an event) and `transform` (which shapes the payload per subscription) are not limited to streams and callbacks. In the non-normative SDK guidance of SEP-3415, the Model Context Protocol (MCP) Events Extension (2026-10-05), the SDK runs these same hooks when an `events/poll` request reads from the emit-only ring buffer, the store of recently emitted events. Poll subscribers consequently get the filtering and shaping that push and webhook subscribers get.